Field technicians at a utility contractor complain that Claude's phone apps are closed to them. Their Enterprise admin, Oskar, has the organization's Mobile app restriction on Block all mobile apps and tries to exempt them with a custom role that has no restriction. They stay blocked.

When the organization setting and a user's custom roles disagree, Claude applies the most restrictive option. A custom role can tighten the organization's restriction but never relax it. The same logic holds among roles: a technician with three custom roles is blocked if just one of them carries a restriction. To free the technicians, Oskar needs the organization at No restriction, with a restricting role applied to everyone else. Restricting by role is available only on Enterprise plans.